**Tool results and the gateway's Bedrock guardrail**

Tool results hold what Claude's tools return, such as file contents and web pages. An Amazon Bedrock guardrail applied through the Claude apps gateway's `guardrail` block (Claude Code v2.1.281 or later on the gateway server) can't be counted on to evaluate them. In Anthropic's testing, a word filter didn't evaluate tool results, with or without the input tags that the gateway's `input_tagging` key adds.